**A short list of signals for a marathon coach app**

While replacing her Messages API loop, the developer of a marathon-training app writes down three moments her code must handle: giving Claude a runner's request, looking up mileage with her own function, and noticing that the plan is finished.

Claude Managed Agents (beta, header `managed-agents-2026-04-01`) communicates with a session through events, and each moment has its own event type:

- `user.message` goes from her client to the session and carries the task, such as "build a 16-week plan."
- `agent.custom_tool_use` arrives from the session, and her client responds by running the custom tool, here the mileage lookup declared with JSON Schema.
- `session.status_idle` is emitted when the agent has nothing more to do, so her client can stop reading.

Built-in tools such as bash and file operations need no handler from her, since they run automatically in the session sandbox.